The 1-hour cache in Claude's prompt caching is the extended lifetime (TTL) option offered alongside the default 5-minute lifetime. For requests sent through the Message Batches API, the 1-hour option is typically the better of the two and can help improve cache hits, which are reads of a previously cached prompt prefix. The reason is timing: it is common for batch requests to take between 5 minutes and 1 hour to complete.